**Q: My batch ended, but one answer stops halfway. Did the batch get cut off?**

I submitted product-description jobs for `claude-opus-5-6` through the Message Batches API with Resumable Messages turned on. The batch finished, yet one description is clearly incomplete. I expected the batch to wait in a paused state until I told it to go on.

**A:** A batch has no such paused state. With Resumable Messages, a beta feature enabled by the `resumption-2026-10-08` header, pausing happens to a single request, which can stop before Claude completes its turn. The Message Batch around it doesn't pause. If that result's message has `stop_details.resumption` with `type` set to `available`, the request paused and came back with a resumption token. Send the token in a later batch to pick the turn up again.